How much can go into one call? The question comes up when a genealogy app packs a whole box of scanned family letters into a single request and the Claude API rejects it with HTTP 413.

That status has the type `request_too_large`: the request exceeds the maximum allowed number of bytes. The maximum is set per endpoint. On the first-party Claude API the limits are:

| Endpoint type | Maximum request size |
| --- | --- |
| Messages API | 128 MB |
| Token Counting API | 128 MB |
| Batch API | 256 MB |
| Files API | 500 MB |

On the first-party API, Cloudflare returns this error before the request reaches the API servers. These figures are for the first-party API only, so limits on other platforms need a separate check.

The app should measure each request body in bytes and split the letters across several requests that each fit the endpoint's limit.